Tomás keeps his bank's inventory of third-party software, and each row needs a rights holder and a year. He is stuck on a set of financial research skills that sits in a repository under Anthropic's GitHub account but carries another company's brand. Whose name belongs in the row, and what does an open-ended year mean?

The item is the S&P Global plugin in the anthropics/financial-services repository. Its copyright notice reads: "Copyright 2026-present Kensho Technologies, LLC." The holder to record is therefore Kensho Technologies, LLC. The word "present" has a defined meaning here, because the notice says the present date is determined by the timestamp of the most recent commit in the repository. Tomás can enter 2026 as the start, check the latest commit's timestamp for the end of the range, and note that the plugin is licensed under the Apache 2.0 License.